A school-timetabling vendor gives every district its own agent and starts all of them together for a load test. Some agents fail to reach the calendar MCP server, then succeed on a retry a minute later with nothing changed.

The agents authenticate with workload authorization grants, a beta feature of Claude Managed Agents available by request. A grant is a short-lived JWT that Anthropic signs and trades for an access token, and Anthropic limits how many grants it signs for one organization each minute. Past that limit, calls that need a new token fail until the next minute.

Each agent gets its own token for each `wag` credential, so many different agents making first calls all need grants, whereas sessions of a single agent share one token. The vendor can spread the first calls over several minutes, or send a failed session another message once the next minute begins.